Claude Fable 5 was measured by Anthropic at different effort levels on FrontierCode Diamond, a set made up of the hardest 50 tasks. Effort is the setting that tells Claude how hard to work. At low effort the model scored 11.5% for $5.35 per task, and at max effort it scored 30.9% for $19.00 per task. Anthropic summarized the change as about 2.7x the score (+19 points) for about 3.5x the cost.